**Questions and answers for Windows users updating to Claude Code 2.1.111**

*Is the PowerShell tool available to everyone on Windows?*
Not all at once. Claude Code, Anthropic's terminal coding agent, began rolling the tool out progressively on Windows in 2.1.111. The `CLAUDE_CODE_USE_POWERSHELL_TOOL` variable lets a user opt in or out. Linux and macOS users enable it with `CLAUDE_CODE_USE_POWERSHELL_TOOL=1`, provided `pwsh` is on PATH.

*Why did `CLAUDE_ENV_FILE` do nothing before?*
On Windows it was a no-op until this release, as were SessionStart hook environment files. Both apply from 2.1.111.

*What changed for permission rules with drive letters?*
Rules containing drive-letter paths became correctly root-anchored. Paths whose only difference is the case of the drive letter now count as the same path.

*Why did `Ctrl+U` wipe my whole prompt?*
This change is not specific to Windows. In 2.1.111 the key began clearing the entire input buffer, where it earlier deleted to the start of the line. Pressing `Ctrl+Y` restores the text. `Ctrl+L` changed too, adding a forced full screen redraw to its clearing of the prompt input.

*What happens after a mistyped subcommand?*
For a near miss, Claude Code 2.1.111 proposes the closest match. Entering `claude udpate` returns "Did you mean `claude update`?".

*Why do plan file names look different?*
They now derive from the prompt rather than from purely random words, as in `fix-auth-race-snug-otter.md`.